`prefix_mismatch_behavior: "drop_block"` changes how the Claude API treats an invalid thinking block returned to Claude Fable 5.2. The block is dropped, whereas the default value `"error"` produces a 400 error. A block turns invalid when something ahead of it changed between requests: an edited earlier message, a rebuilt `system` or `tools`, or compaction done on the client. Dropping blocks can raise output tokens, so treat `"drop_block"` as a stopgap while those edits get fixed.